Extension negotiation in the Model Context Protocol (MCP) was left unchanged when extensions gained maturity stages. What was revised is the lifecycle from SEP-2133, which now has stages determining the allowed protocol changes, their approvers and the stability that implementers can expect. The proposal that made this lifecycle update without touching negotiation is SEP-3392, "Extension Lifecycle", created on 2026-09-25. It has Final status, so anything that changed afterward is found in the current specification instead.